An internal HR question-answering bot ran well on the Claude API. After the company pointed it at Amazon Bedrock (`bedrock-runtime`), every request came back with a 400 error. The body still included `"cache_control": {"type": "ephemeral"}` at the top level.

That field turns on automatic prompt caching, which picks the end of the reusable prefix for you. It's available on every platform except Amazon Bedrock (`bedrock-runtime`), where the API rejects it with a 400.

Prompt caching itself still works there through explicit cache breakpoints. The developer removes the top-level field and places `cache_control` on the content block where the reusable content ends, such as the system prompt:

```json
{
  "system": [
    {
      "type": "text",
      "text": "You answer questions about the employee handbook.",
      "cache_control": { "type": "ephemeral" }
    }
  ]
}
```